**At roughly what tool count should I start worrying about Claude choosing badly? I always thought more options could only help.**

More options stop helping fairly early. Claude's ability to pick the right tool degrades once more than 30–50 tools are available to it.

That range is not a ceiling on your catalog, though. With the tool search tool, supported on Claude 4.5 and later models such as `claude-opus-5-6`, Claude searches first and loads only a focused set of relevant tools. It then chooses among those few, so selection accuracy stays high even when the catalog holds thousands of tools. To get this behavior, include a tool search variant in the `tools` list and set `defer_loading: true` on the tools that shouldn't be loaded at the start.